JetBrains is a medium-sized software company based in Europe and a leader in integrated development environments (IDEs). According to Anthropic's customer case study "JetBrains builds developer tools with Claude in Amazon Bedrock," the company uses Claude in Amazon Bedrock for its AI-enhanced development tools. Those tools include Junie, the JetBrains AI coding agent. The case study lists AWS as the partner and Claude Platform as the product.